**Claude answered my tests, but the bucket shows nothing new**

*Asked by a developer:* Test calls through our workspace with Enterprise Frontier Safeguards (EFS) on all returned normal responses. Our bucket has no new objects, though. Responses mean it works, right?

*Answer:* Responses aren't the test. When your platform holds the bucket, the EFS setup works when new objects appear under `slab/` or `safeguards-data/slab/`, so look in both places. If neither has anything new, the setup isn't confirmed, and your first customer's real requests should wait.

Next, work through the checks for your kind of storage: one set covers an Amazon S3 bucket and another covers a Cloud Storage bucket. Once objects do appear, wait 10 minutes after the first new one before sending real traffic.